Next quarter, Dana's infrastructure group at an online retailer plans to move its dashboards from Datadog to Grafana. She hesitates to set up an AI incident assistant now if every instruction has to be rewritten after the migration.

With Anthropic's On-Call Kit, no such rewrite is needed. Its skills, the markdown files that each tell Claude how to do one job, never name a specific vendor. They refer to capabilities: the metrics source, the log store, the pager, the code host. One generated file, `STACK.md`, maps each capability to the tool the channel actually has connected. Each line of that mapping is called a capability binding, for example "metrics" bound to "Grafana".

Because the vendor lives in `STACK.md` and not in the skills, Dana can swap Datadog for Grafana, or PagerDuty for Opsgenie, and no skill changes.